**`VideoRenderElement_ACTIVE`, `VideoRenderElement_NORMAL` and `VideoRenderElement_PREVIEW`**

These three values name the video element types in Custom UI mode of the Zoom Meeting SDK for Windows, as described by the partner-built Zoom plugin in anthropics/knowledge-work-plugins. A video element is a render slot inside a video container. `VideoRenderElement_ACTIVE` is the active speaker element. `VideoRenderElement_NORMAL` displays one specific participant. `VideoRenderElement_PREVIEW` shows the local camera before joining and is used for pre-meeting camera setup. The type is the second argument when a slot is created:

```cpp
pContainer->CreateVideoElement(&pElement, type);
```